**Q: My custom command is gone from the slash menu in Claude Code, and I saw a "skill or command name refused" notice at startup. Can Claude still run the command even though I can't see it?**

No. If Claude Code refused the name that the item goes by, the item isn't loaded. That name can be a skill's directory name, a command file's name, or the subfolder that holds a command file. An item refused this way is absent from the `/` menu, and Claude has no way to invoke it either.

You can confirm this case in the debug log, where the item's line reads `<name> is not offered`. A refused frontmatter `name` on a skill is a separate case, in which the skill does load.